# On Team plans, CVP covers the whole organization

Ingrid manages a small IT consultancy on a Claude Team plan. She wants relaxed cyber safeguards for the two colleagues who protect the firm's own network, while everyone else carries on serving clients from the same organization. She can't find a per-user switch.

There isn't one. On Team plans, access to the Cyber Verification Program (CVP), which adjusts Claude's cyber safeguards for verified security professionals, turns on automatically after approval and applies to the whole organization. It can't be limited to internal work.

That affects her client business. An organization with CVP access must not serve customers until Anthropic has approved that service or product for external use. Ingrid would need that approval before serving clients from this organization. Claude Console differs: there, CVP applies only to the workspaces it is assigned to.